**Python example for on-demand compaction?**

*Need the call shape for the Anthropic Python SDK. Which method, which arguments?*

Use the beta client method `client.beta.messages.create`, because on-demand compaction is a beta feature of the Claude API. The `betas` argument carries the header value, and `compaction` asks for the summary. Type the history as `list[BetaMessageParam]`, imported from `anthropic.types.beta`.

```python
import anthropic
from anthropic.types.beta import BetaMessageParam

client = anthropic.Anthropic()

history: list[BetaMessageParam] = [
    {"role": "user", "content": "Help me name the entities for a recipe app."},
    {"role": "assistant", "content": "Start with Recipe, Ingredient, and Step."},
]

response = client.beta.messages.create(
    model="claude-opus-5-6",
    max_tokens=16000,
    betas=["compact-2026-09-04"],
    messages=history,
    compaction={"type": "summarize"},
)
print(f"Stop reason: {response.stop_reason}")
```

A call that returns the summary block prints the stop reason `compaction`.